**For a quick browser demo of the Zoom Team Chat API, I assumed copying values out of the OAuth flow by hand was the suggested shortcut. Is it?**

No. The Team Chat OAuth setup example in the Zoom plugin for Claude (anthropics/knowledge-work-plugins) recommends an in-app web flow for browser demos. The whole OAuth flow stays inside your app, and the stated reason is to avoid manual copy/paste mistakes. In that pattern the user starts from a button in your UI and goes to Zoom's consent screen, a callback route in your app exchanges the authorization `code`, and the callback page stores the token and redirects back to the app.